# A tour of the Claude Tag admin page

Once Claude Tag, Claude's Slack teammate for Team and Enterprise plans, has launched, you manage it from claude.ai's Organization settings › Products › Claude Tag. The page holds these items:

| Item | Purpose |
|---|---|
| Enable switch | Turns Claude Tag on or off for the organization |
| `Who can tag Claude` row | `Edit` chooses who may use Claude Tag |
| `Direct messages` row | `Edit` opens the `Allow direct messages` toggle |
| Included-usage meter | Present if you started on a promotion |
| `Claude’s access` | Its `Channels` tab has a page for Slack and for each workspace and channel |

**Is the audience for channels set separately from the audience for DMs?** No. The `Who can tag Claude` choice covers channels and direct messages together. Click `Edit`, select an option, then `Save`.

**How do I limit Claude Tag to our own people?** On a Team plan, choose `Only members of your organization`. On Enterprise, choose `Only roles with Claude Tag access`. Either way, a Slack user must have connected a Claude account in your organization, and on Enterprise their role has to grant Claude Tag access too. Team plan admins should know that another company's people can sometimes still use it in a Slack Connect channel, which ends when `How should Claude work in channels with guests` is set to `Restrict`.

**What are the tools I connect on this page?** They are connections: sign-ins that belong to Claude Tag, shared by the workspace or a channel, with each action recorded under Claude Tag's name so it can be audited and revoked. They differ from connectors, the private tools on a user's own claude.ai account, which serve that user's one-to-one direct messages with Claude Tag.